**Q: Some of our worst problems creep up gradually and never trigger a page. As far as I know, Claude Tag only reacts to alerts that tag it, so it's no use for those, right?**

It can cover those too, with a routine, which is work that Claude Tag runs on a schedule. Set up a routine that compares the alerting dashboard with its state at the last check. For anything new, Claude posts the same kind of investigation that it gives a paging alert: what broke, why and a proposed fix. A problem that builds slowly and pages nobody is therefore still investigated. The routine posts only when something changed, so a check that finds no difference adds nothing to the channel.